A data team at a retail chain uses Claude on Google Cloud in the Anthropic managed setup. Farid, their analyst-turned-developer, wants to drop a Skill that nobody needs anymore, and he is unsure where his project and workspace belong in the request.

For the Delete Skill call on Google Cloud (Anthropic managed), both values are part of the URL, and a gcloud access token handles authentication:

```bash
curl https://claude.googleapis.com/v1/projects/$ANTHROPIC_GOOGLE_CLOUD_PROJECT/locations/global/workspaces/$ANTHROPIC_GOOGLE_CLOUD_WORKSPACE_ID/invoke/v1/skills/$SKILL_ID \
    -X DELETE \
    -H 'anthropic-version: 2026-10-21' \
    -H "Authorization: Bearer $(gcloud auth application-default print-access-token)"
```

The project follows `projects/`, the location is `global`, and the workspace ID follows `workspaces/`. After `invoke` comes the usual path, `/v1/skills/$SKILL_ID`. The shell runs `gcloud auth application-default print-access-token` and places its output in the `Authorization` header as a bearer token.